# Choosing How an MCP App View Registers Its Tools

A view, meaning one rendered instance of an MCP App's UI in Claude, can expose app tools (actions with which Claude changes what the open app shows) in either of two ways. The MCP Apps SDK offers `app.registerTool`, paired with a schema library, and the `onlisttools` and `oncalltool` handlers, paired with JSON Schema that you author. Three questions settle the choice.

**How does the view load the SDK?** When it comes from a CDN, register with the handlers, and leave the existing CDN import where it is rather than switching to `import { App } from "@modelcontextprotocol/ext-apps"`. A script that imports the SDK and `zod` by package name needs bundling, because browsers can't resolve those names.

**Who should write the input schema?** If you want to avoid JSON Schema, choose `app.registerTool` and call it once for each tool. The input schema you pass has to be a schema object from a library implementing Standard Schema with JSON Schema output; zod 4.2 or later is one example. The function needs `@modelcontextprotocol/ext-apps` 1.7.0 or later.

**Are you prepared to write the handler pieces?** Hand-written JSON Schema involves three parts:

- `onlisttools` hands back the tool definitions.
- `oncalltool` executes each call, and it has to check the arguments because the handlers perform no validation.
- The `App` constructor receives `{ tools: { listChanged: true } }` as its second argument.

Whichever route you take, app tools aren't offered in every organization or conversation.